A people operations manager at a manufacturing plant has four employees going out in the same month for quite different reasons. He wonders which categories of absence he will be asked to choose among when he records each one.

When he runs `/employment-legal:log-leave`, the command for the log-leave skill in the employment-legal plugin of Anthropic's claude-for-legal repository, the intake prompt asks about leave type this way: "Leave type: FMLA / state leave (which state) / USERRA / ADA accommodation". That gives four options: FMLA, state leave, USERRA and ADA accommodation. For state leave, he also needs to name the state. The answer matters because Claude then looks up the applicable entitlement for that leave type in the employee's jurisdiction, using the jurisdiction table in the plugin's `CLAUDE.md` configuration file.